**Q: I lead a security team. Am I right that Rubrik and Tanium were among the vendors added to Claude Marketplace in November 2026?**

Yes, both were. Anthropic's Claude changelog entry of November 4, 2026 named five new security listings in Claude Marketplace: Chainguard, Checkmarx, Cyera, Rubrik, and Tanium. Claude Marketplace is where teams find partner tools and services to get more from Claude, and security was one of four areas that gained listings in that update, alongside developer infrastructure, creative, and productivity. Of the groups named in the announcement, security had the most partners listed. The same entry put the Marketplace's total at over 25 partner agents and products.